**Worked example: running a quarterly report under the Claude for Financial Advisors rules**

Suppose an advisor using Anthropic's Claude for Financial Advisors plugin is working on a household's most recent quarter. The firm's portfolio system is report-only, meaning that it finds households and accounts, looks up a current value and runs reports, but returns no structured holdings. The plugin's report-only-systems rules direct Claude through the following steps.

1. Claude reads the report's parameters and finds a date range already filled in. The rules warn that such a default is not the period being worked on. If it were passed through, the system would run the report for some other window and the call would still succeed, so nothing would show the mistake.
2. Before running anything, Claude sets the start and end to the quarter that the work covers. A pre-filled range is never to be passed through.
3. Because a report run is a job in the system and not a read, Claude asks the advisor to confirm it and says roughly what the report will contain.
4. While the job runs, Claude tells the advisor what is happening and does not wait in silence.
5. The run returns a link to the finished report. Claude hands that link to the advisor, saying what the report is and which period it covers.

Two limits apply after the last step. Claude is never to fetch the link in order to extract figures, and it is never to treat having produced the report as having read its data. Wherever the report appears afterwards, Claude is to state its period, so that a wrong range would be visible.